**Worked example: checking one FastMCP tool against the mcp-builder checklist**

The Python MCP guide in the mcp-builder skill of Anthropic's anthropics/skills repository sets configuration rules for each tool in an MCP (Model Context Protocol) server. The skeleton below, built from the guide's own patterns, uses FastMCP from the MCP Python SDK and Pydantic, the library that validates input.

```python
from mcp.server.fastmcp import FastMCP
from pydantic import BaseModel, Field
from typing import Optional

mcp = FastMCP("example_mcp")

class ServiceToolInput(BaseModel):
    '''Input model for service tool operation.'''
    param1: str = Field(..., description="First parameter description (e.g., 'user123', 'project-abc')", min_length=1, max_length=100)
    param2: Optional[int] = Field(default=None, description="Optional integer parameter with constraints", ge=0, le=1000)

@mcp.tool(name="tool_name", annotations={...})
async def tool_function(params: ServiceToolInput) -> str:
    # Implementation
    pass
```

**Decorator.** Both `name` and `annotations` are present, as the checklist demands of every tool. The `{...}` is a placeholder, and the finished tool must set `readOnlyHint`, `destructiveHint`, `idempotentHint` and `openWorldHint` correctly.

**Input.** The model subclasses `BaseModel`, and each `Field()` has an explicit type, a description and constraints. Pydantic does the validating, so the function needs no manual checks.

**Docstring.** Here the skeleton falls short, because `tool_function` has none. The checklist wants a comprehensive docstring that states input and output types explicitly. A tool that returns a dict or JSON must also document the complete schema structure of that return value.

**File hygiene.** The Code Quality group asks for proper imports, Pydantic's included, and type hints throughout the code, and this skeleton has both. It has no constants yet. Any that are added belong at module level with UPPER_CASE names.